**Q: Bumping the Zoom Video SDK wrapper in a React Native project. What should I check?**

The React Native version-drift guide in the Video SDK skill of the Zoom plugin, a partner-built Claude plugin in Anthropic's knowledge-work-plugins repository, lists five upgrade steps:

1. Compare the wrapper package version and exported type signatures.
2. Re-check join config/property names and enum constants.
3. Re-test the full lifecycle: init -> join -> media/helper calls -> leave -> cleanup.
4. Re-validate the event types used in app listeners.
5. Re-run smoke tests on both iOS and Android.

The checklist follows the guide's warning that the React Native wrapper, the native Video SDKs and the docs may drift independently. A smoke test on only one platform leaves step five unfinished.